# How to turn on Bash sandboxing in Claude Code

Bash sandboxing runs the shell commands that Claude issues inside a sandbox, which is a set of limits that your operating system places on a running program. The feature is off until you enable it, and it runs on macOS, Linux, and WSL2. On Windows, run Claude Code in WSL2 to use it.

**Step 1: Install the prerequisites if your platform has them.** On Linux and WSL2, two packages have to be installed before you enable the sandbox. The "Set up Bash sandboxing" page of the Claude Code docs walks you through the installation.

**Step 2: Run the command.** Inside Claude Code, type:

```
/sandbox
```

**Step 3: Choose a sandbox mode.** One such mode is auto-allow, which approves most sandboxed Bash commands for you so that fewer permission prompts appear.

**Step 4: Allow what your work needs.** By default, sandboxed commands can write to the folder you started Claude Code in and to a temporary folder that Claude Code creates. Writes anywhere else can fail, and Claude Code can ask you before a command connects to a website or server you haven't allowed. Once the sandbox is on, you can allow the folders, websites, and programs that your project depends on. "Set up Bash sandboxing" shows how to do this as well.

**Warning:** Bash sandboxing isn't a security boundary. Anyone who can choose the commands Claude runs, for example through a malicious repository, can get around it. To limit what Claude Code itself can reach, run it in a container or virtual machine.